Whether logging to stdout is acceptable in an MCP (Model Context Protocol) server depends on how the server communicates. When the JSON-RPC messages travel over standard input and output, as in a STDIO-based server, log lines on stdout damage them. When the server answers over HTTP, stdout output has no effect on the responses. Standard output logging is thus permitted for HTTP-based servers and forbidden for STDIO-based ones.